The Ramp Data MCP, offered to Claude users as the Ramp Data plugin in the Claude marketplace, has three Ramp Rate tools that deal with categories. Ramp Rate is the part of Ramp Data covering vendor adoption, pricing, and switching trends. Its category tools are named for listing categories, getting a category summary, and getting a category's vendors:

```
ramp_rate_list_categories
ramp_rate_get_category_summary
ramp_rate_get_category_vendors
```